To express profitability as a percentage, each profit figure is divided by Net Revenue: Gross Profit gives Gross Margin %, EBITDA gives EBITDA Margin %, EBIT gives EBIT Margin %, and Net Income gives Net Income Margin %. EBIT is earnings before interest and taxes, and EBITDA is reached either by adding depreciation and amortization to it or by taking operating expenses away from Gross Profit. These definitions are the margin formulas in `formulas.md`, which belongs to the 3-statement-model skill of the model-builder plugin in Anthropic's anthropics/financial-services repository.